Automatic paging in an SDK doesn't protect a long read of Claude usage or cost rows from interruption. If the data behind Claude Platform's beta Usage and Cost Analytics API refreshes partway through, the cursor that points to the next page expires, whether an SDK iterator or a curl loop is holding it. Write the job so that it restarts at page one when this happens. The signal to watch for is an HTTP 410.